**Q: How does Anthropic's Legal Productivity Plugin know what terms our company will accept in a contract?**

You tell it in a playbook file named `legal.local.md`, which the plugin's README calls "the heart of the contract review system." It defines three things. Standard positions are your preferred contract terms. Acceptable ranges are what you can agree to without escalation. Escalation triggers are terms that require senior review or outside counsel. The sample playbook shows all three:

```markdown
### Limitation of Liability
- Standard position: Mutual cap at 12 months of fees paid/payable
- Acceptable range: 6-24 months of fees
- Escalation trigger: Uncapped liability, consequential damages inclusion
```

The default examples reflect U.S. positions (Delaware, New York, California). Teams under other legal systems must customize the playbook before relying on the plugin's analysis.